Plain HTTP is enough for Zoom web co-browsing only while the page runs on a loopback address or a local development host. Any other host needs a secure HTTPS connection. According to the zoom-cobrowse-sdk reference skill in the partner-built Zoom plugin for Claude, this is a requirement of the Zoom Cobrowse SDK, the library through which support agents view a customer's browser in real time.